**Q: I assumed streaming wasn't an option with tool use when it launched for Claude 3. Was that the case?**

No, the two worked together at launch. When Anthropic made tool use generally available for the Claude 3 models on May 30, 2024, tool use with streaming was one of the built-in features meant to help developers customize the end-user experience. Tool use is what lets Claude interact with external tools and APIs. According to Anthropic, adding streaming reduces wait times and enables real-time responses. The company's example was a customer support chatbot, where streaming makes for smoother, more natural conversations.